**The app boots cleanly with Sentry and OpenTelemetry after our move to `anthropic` Python SDK 1.x. No exceptions means the monitoring survived, right?**

A clean start proves nothing here. SDK 1.x sends its requests through `httpx2`, a fork of `httpx`. Libraries that observe or stub HTTP by patching `httpx` still import without complaint, but they silently stop seeing the SDK's requests, and nothing fails loudly. OpenTelemetry's `HTTPXClientInstrumentor` and Sentry's `httpx` integration are affected, and so are the testing tools `respx`, `pytest-httpx` and `vcrpy`.

To restore visibility, call `httpx2.alias_httpx()` before those libraries or `httpx` are imported, so that `import httpx` resolves to `httpx2`. For instrumentation, that means the top of the application's entry point.